The controller at a fund-owned manufacturer has a small team buried in paperwork at every month end. Her sponsor wants an early AI trial, and she asks where such trials tend to get going soonest.

Anthropic's `ai-readiness` skill, in the private-equity plugin of the anthropics/financial-services repository, has Claude identify the top 2-3 leverage points at each portfolio company, and it calls back-office work usually the fastest to pilot. It lists three back-office patterns. The first is invoice processing, AP/AR (accounts payable and receivable) matching and expense categorization. The second is contract abstraction for vendor agreements, leases and customer MSAs (master service agreements). The third is month-end close work: reconciliations, flux commentary and first drafts of lender reporting. Her team's monthly crunch falls under that third pattern.